**Q: I saw something called "Pydantic AI" in the Claude marketplace. What is it, and what's it for?**

The Pydantic AI entry in the Claude marketplace on claude.com is a plugin, and its purpose is to help with writing code that uses Pydantic AI. The listing states the aim in one line: "Write accurate Pydantic AI code from the start." That wording is the listing's own claim about what the plugin does, and its emphasis falls on getting Pydantic AI code correct from the beginning. Anyone who wants a closer look before installing can follow the "View source" link on the marketplace page, which points to the plugin's source.